Before each morning's batch of route-planning tasks, the developer of a dog-walking marketplace logs in to her server and scans the process list to guess whether anything is ready to pick up agent jobs.

Claude Managed Agents (beta) reports this directly for a self-hosted environment, the queue that her environment worker polls. The work stats include `workers_polling`, which should be at least 1 when a worker is connected. In the Python SDK:

```python
client = anthropic.Anthropic()

stats = client.beta.environments.work.stats(environment_id)
print(f"workers_polling={stats.workers_polling}")
```

She runs this on her own machine with `ANTHROPIC_API_KEY` set to her Claude API key; the environment key is the wrong credential for this call. The field is spelled `workersPolling` in Java and PHP, and `WorkersPolling` in C# and Go.